Mutiny rebuilt its core creation experience around an LLM-native data model, where LLM stands for large language model. The sales-asset startup, which runs on Claude Opus, aligned the rebuild to coding principles and frameworks like Tailwind that Anthropic's case study says Claude performs well on. The purpose was to let the agent make visual decisions independently. Changing models alone was not enough to get an agent that could, in CTO Nikhil Mathew's words, "produce a wide range of well designed outputs on the first try."